**How do I trace a retrieved chunk back to its document in the cookbook's vector database?**

*I've built retrieval pipelines before. What does the `VectorDB` class in the Claude Cookbook's Contextual Retrieval guide keep next to each vector?*

Five metadata fields per chunk: `doc_id`, `original_uuid`, `chunk_id`, `original_index` and `content`. While loading the dataset, the September 2024 guide's Python class builds one dictionary for each chunk it embeds:

```python
metadata.append(
    {
        "doc_id": doc["doc_id"],
        "original_uuid": doc["original_uuid"],
        "chunk_id": chunk["chunk_id"],
        "original_index": chunk["original_index"],
        "content": chunk["content"],
    }
)
```

The first two values come from the parent document and the other three from the chunk itself. Every result of the class's `search` method includes this dictionary under the `metadata` key, so a hit gives you the document identifiers along with the chunk's text in `content`.